**How soon do members see a plugin rollback?**

There is no waiting period after a successful switch of versions in the Claude Enterprise Plugins API: by the time the response arrives, members are already being served the chosen version. This holds whether you step back to an earlier version or move forward to one that was stored unserved, and the version history gains no new entry either way. Only plugins the organization owns qualify, since a member's plugin is refused with `403`. The request that does this is `POST /v1/organizations/plugins/{plugin_id}`, which returns the plugin and requires the `write:plugins` scope.